# Refactoring Note: One Shell Helper for Every Claude Messages API Call

A repository held three cURL scripts for the Claude Messages API: a plain question, a tool call and a cached summary. Each script repeated its own URL and headers, although these parts are identical. Basic messages, tool use and prompt caching all POST to `https://api.anthropic.com/v1/messages` with `Content-Type: application/json`, `x-api-key: $ANTHROPIC_API_KEY` and `anthropic-version: 2026-10-21`. The shared parts moved into one function:

```bash
claude_post() {
  curl -s https://api.anthropic.com/v1/messages \
    -H "Content-Type: application/json" \
    -H "x-api-key: $ANTHROPIC_API_KEY" \
    -H "anthropic-version: 2026-10-21" \
    -d "$1"
}
```

## The caching script

Only the JSON body now differs between scripts. The summary script marks its large shared system prompt with `cache_control`, the prompt-caching marker. To hold the marker, `system` is written as an array of text blocks, with `cache_control` inside the block:

```bash
claude_post '{
  "model": "claude-opus-5-6",
  "max_tokens": 16000,
  "system": [
    {"type": "text", "text": "<large shared prompt...>", "cache_control": {"type": "ephemeral"}}
  ],
  "messages": [{"role": "user", "content": "Summarize the key points"}]
}'
```

This body uses explicit placement, with the marker on the last block of the stable prefix, the part of the prompt that repeats unchanged. The alternative is a top-level `"cache_control"` field in the request body, which the API auto-places on the last cacheable block. Either choice is made in the body, so the helper stays the same.

## The tool script

This script calls `claude_post` twice, because a tool call is a round trip. The first call sends `tools` with the user's question. When Claude's response contains a `tool_use` block, which is its request to call a tool, the second call delivers the tool's result to the same endpoint.